**Why so few log records for `execute_office_js` script errors in Claude for M365?**

Only a small share of those failures is reported. When a script that Claude wrote for the `execute_office_js` tool throws an error, or Office rejects one of the script's calls, the add-in sends a diagnostic log record to your custom OpenTelemetry collector for about one in a hundred of them. Diagnostic records are the add-in's own warning and error logs, delivered to `{your_url}/v1/logs`. Two other script outcomes are treated differently: a script that times out, and a script that the add-in refuses to run, each send a record every time. Comparing raw record totals across these cases would therefore understate thrown errors and rejected calls.